# Worked example: a latency gate with the MCP Inspector CLI

A team wants its CI job to fail whenever the `search` tool on its MCP server becomes slow. The MCP Inspector CLI handles this with `--load`, which calls a target repeatedly and concurrently and prints a summary of latency and error rate where a normal run would print a result. The target can be a single tool, as here, or a weighted mix of tools, resources and prompts.

```bash
mcp-inspector --cli <server> --method tools/call --tool-name search \
  --tool-arg query=mcp --load --load-concurrency 20 --load-duration 30 --load-max-p99 250
```

`<server>` stands for the way the server is selected, such as a stdio command or a URL with `--transport http`. The run keeps 20 calls in flight for 30 seconds, and `--load-max-p99 250` sets a threshold of 250 ms on p99, the 99th-percentile latency.

The threshold is what makes the run a gate. With no threshold or baseline set, a completed load run exits `0` no matter how many calls failed. With one set, a breach exits `10`. The summary comes first, so the job log still shows the numbers.

Every non-zero exit also writes one JSON line to stderr, the error envelope. After a breach, its `code` names the check that tripped, for example `load_p99_exceeded` or `load_regression`. Appending `2>&1 | tail -1 | jq .error` to the command extracts it.

If an engineer presses Ctrl+C partway through, or the process receives SIGTERM, the CLI prints a summary of the calls that completed and exits `130` with the envelope code `interrupted`. Each exit code maps to a stable failure class, so the job can tell a slow tool (`10`) from a cancelled run (`130`) without reading any prose.